# Two engineers review an overnight agent for Claude Platform on AWS

*Ines designed a Claude Managed Agents job that refactors a large repository overnight. Tom reviews the design before it ships on Claude Platform on AWS, Anthropic's platform accessed through an AWS account.*

**Tom:** Is everything in your design offered here?

**Ines:** The building blocks are. Claude Managed Agents on Claude Platform on AWS covers agents, environments, sessions and scheduled deployments, along with credential vaults, memory stores, webhooks, multiagent orchestration and self-hosted sandboxes. Three things differ from the first-party version: reauthenticating autonomous sessions, memory stores in self-hosted sandboxes, and worker authentication on self-hosted environments.

**Tom:** Start with the first. How long does the job run unattended?

**Ines:** About nine hours.

**Tom:** It will need reauthentication partway through. A session with no user events runs autonomously for up to 6 hours, and after that it requires reauthentication before it goes on. Sending any user-role event to the session does that, so the orchestration code has to send one.

**Ines:** I'll add it. The session also attaches a memory store of coding conventions, and I planned a self-hosted environment.

**Tom:** That pairing is rejected at session creation on Claude Platform on AWS. It works on first-party Claude Managed Agents, where cloud and self-hosted sessions can both attach memory stores. Here only cloud environments can.

**Ines:** Then it moves to a cloud environment. The last piece is our issue tracker's MCP server, which I meant to reach through an MCP tunnel.

**Tom:** MCP tunnels aren't currently available on Claude Platform on AWS. Only MCP servers exposed over the public internet are supported.